Greeting-card verses from a small print shop's generator take longer than customers like. The owner is happy with her Claude model and effort level, and she would like many prompt phrasings tried for her. So far she judges verses by reading a few.

On the Claude API, `/claude-api hillclimb` with the goal "Cut latency" does this job: it tries wordings against the project's eval, the test that shows whether answer quality held. It therefore needs a runnable eval, and she has none. `/claude-api latency-optimize` deals with that gap first. It says once that there is no eval and offers `/claude-api build-eval` once, continuing in the same session on a yes. If she can't build one now, it suggests the cheapest check she would accept, such as old and new outputs side by side, and anything changed is labeled "quality not checked".